**Need the `<chart-digest>`, `<gateway-digest>` and `<client-digest>` values for the MCP tunnel commands. Where from?**

Get them from the MCP tunnel releases page, along with the chart version. All three digests start with `sha256:`, and they replace the placeholders in the Claude Enterprise tunnel's verification and build commands.

Don't read them off the registry. Older releases that Anthropic signed also pass the cosign signature check, so a passing result alone doesn't show that you have the release you meant to deploy. The releases page matters for one more value: if the signing identity changes, it gives the new pattern to pass to cosign's `--certificate-identity-regexp` flag.